Every Monday a construction site manager named Dale has to answer the same questions before the crew meeting: what is late, what is stuck waiting on something else, and who has too much on their plate. His team tracks its work in Astravue, and he prepares his meeting notes in Claude.

With the Astravue App added to Claude, Dale can gather these answers without leaving the conversation. The app lets him track overdue work, review blockers and dependencies (tasks that depend on other tasks), and get a live view of team workload. In the same chat he can log time, manage checklists and manage comments, for example leaving a comment on a delayed task.